`IssueSchema` is the full issue record in the Canopy build plan, the specification of a JIRA-like app in Anthropic's archived `riv2025-long-horizon-coding-agent-demo` repository. This Zod schema extends `CreateIssueSchema`, which holds the input fields, with `id`, a string `key` such as "CAN-123", `status` (default 'todo'), `reporterId`, `sortOrder` (default 0), optional `resolvedAt` and `timeSpent` (default 0). The related `UpdateIssueSchema` takes the partial Create schema and adds optional `status`, `sortOrder`, `resolvedAt` and `timeSpent`.

```typescript
export const IssueSchema = CreateIssueSchema.extend({
  id: z.string().uuid(),
  key: z.string(), // e.g. "CAN-123"
  status: z.string().default('todo'),
  reporterId: z.string().uuid(),
  sortOrder: z.number().default(0),
  resolvedAt: z.string().datetime().optional(),
  timeSpent: z.number().int().default(0),
}).merge(TimestampFields);
```